**Questions and answers: ownership and contact for the S&P Global plugin**

*Which plugin is this?*
It is the partner-built S&P Global plugin in Anthropic's anthropics/financial-services GitHub repository. Its skills produce company tearsheets, industry transaction summaries and earnings previews from S&P Capital IQ data.

*Where does a general question or a piece of feedback go?*
The plugin's README gives two options: write to commercial@kensho.com, or open an issue in the repository. An analyst with a comment on the Earnings Previews skill could use either one.

*Is there a different route for partnership inquiries?*
The README lists partnership inquiries together with general questions and feedback, so the same email address and the same option of opening an issue apply to all three.

*Who holds the copyright?*
Kensho Technologies, LLC holds it. The notice is dated "2026-present".

*How is "present" worked out?*
According to the README, the timestamp of the most recent commit in the repository determines the present date. To find the end of the range, a reader looks up when the latest commit was made.

*Does the plugin come with a warranty?*
The plugin is released under the Apache 2.0 License, and software distributed under that license is provided "AS IS", without express or implied warranties or conditions of any kind. This holds unless required by applicable law or agreed to in writing.